Sending many different JSON output schemas for Claude structured outputs can exhaust an organization's share of compile time. Requests may then fail before Claude runs, including ones whose schema was already compiled. Cutting the number of different schemas helps, and so does retrying later. Except on Amazon Bedrock and Claude Models on Google Cloud (Google managed), which use 529, the failure is a 429 `rate_limit_error` with code `schema_compilation_rate_limit_exceeded`.